# Worked example: clearing the Claude Science desktop app off a Mac

Priya wants the Claude Science desktop app and all its data off her Mac. The app has closed (standalone access ended December 16, 2026, or January 8, 2027 for Enterprise) and is no longer offered for download.

**She checks where the data is.** **Settings > Storage > Data location** shows a folder she chose herself, not the default `~/.claude-science`. Her current projects are in the chosen folder. The default one still has her environments and sign-in, and possibly projects from before the change. A complete removal means deleting both.

**She saves what matters.** Deleting the data folder wipes projects, artifacts, conversation history, environments, and settings, and signs her out. It also destroys the work she could add to Claude, and the app can't recover the folder from her Claude account. So she first adds her work at claude.ai/move-claude-science. She uses **Download** on two artifacts and copies one project's folder. Conversations aren't in a project's folder, so she saves the one she needs as a JSON file.

**She removes the app.** She Control-clicks the Dock icon and chooses **Quit**. Having started it from Terminal with `claude-science serve`, she also stops it there. She moves **Claude Science** from **Applications** to the Trash (the fallback location is **Applications** inside the home folder) and removes the command:

```bash
claude-science stop
rm ~/.local/bin/claude-science
```

**She deletes the data.** After moving her own files out of the chosen folder, she deletes it and `~/.claude-science`. Her app had opened in its own window, so `~/Library/Application Support/Claude Science` goes too. Folders she granted Claude access to are unaffected, because none sits inside the **Data location** folder.